**Claude finished, but the edits still aren't in my Word memo. Next step?**

*Cross-app task from Excel to Word. I waited for it to finish. The memo looks unchanged.*

Try asking Claude to refresh or re-read the file. Waiting was the right first move: when Claude works across Microsoft 365 apps, using the Claude for M365 add-ins to read in one app and write in another, it goes through open files in sequence. Once its current action is complete and the target file still lacks the changes, a refresh or re-read request may be needed. A message such as "Re-read the Word memo" is one way to ask. Keep the memo open in Word, since Claude can only read from and write to files that are currently open.